**Verifying request success on the Claude API**

Verifying request success is the final step in checking connectivity to the Claude API. After making a test request with an API key, the developer checks whether that request was successful. The check can include examining three parts of the result: the response status code, the response body and any error messages.